**Can Claude look over my changes before I commit? Using the desktop app.**

Yes. In the Code tab of Claude Desktop, type `/code-review` into the prompt box and send it. When the review finishes, its findings are posted in the conversation of that session.

Acting on the findings doesn't depend on where the session runs. Whatever the session type, you can write a message in the prompt box asking Claude to fix the problems the review turned up. Local, SSH, and WSL sessions additionally present the findings as a **Code review** card with buttons for working through them, but a typed request to fix them works in any session.